**Q: Can I see what Claude actually makes of the data my tool returns? I'd like to know whether it notices when a result doesn't quite answer the question.**

Yes, read the summarized thinking that follows the tool result. On Claude Sonnet 5.5, request `thinking={"type": "adaptive", "display": "summarized"}` and inspect the `thinking` block in the follow-up response, when the model produces one. In a Claude Cookbook Python example, a user asked whether to move tomorrow evening's outdoor London meetup indoors, and the mock `weather` tool returned `{'temperature': 62, 'condition': 'Cloudy'}`. Claude Sonnet 5.5's thinking noted that this described current conditions, not a forecast for the next evening, and that it should be upfront about the limitation. Its final answer then flagged that limit of the data and advised checking an hourly forecast the next morning.